A backend developer runs Claude Code inside containers on several build servers. The telemetry shows machine names that match none of her servers, and she wants to know which server did the work.

The names belong to the containers. With `OTEL_RESOURCE_INCLUDE_HOST=1` on Claude Code v2.1.326 or later, the attributes `host.name` and `host.id` describe the machine Claude Code runs on. In a container, `host.name` is therefore the container's own host name, not that of the server underneath. `host.id` may be missing altogether if the image has no machine ID.

To identify the machine that runs the container, she declares its name herself in the `OTEL_RESOURCE_ATTRIBUTES` environment variable. By default, keys from that variable are also included as attributes on Claude Code's metric datapoints and events.